**Where the old standing directions went**

Last year a technical editor gave Claude standing directions, such as British spelling and no semicolons, under a setting called **Global instructions**. She also kept an eye on the `CLAUDE.md` file that held them. After she saved a small edit in settings, that file turned up empty.

Her text isn't lost. In Claude Desktop on third-party (3P), where sessions run on the device, users edit **Instructions for Claude** in **Settings > Your Claude**. Text entered earlier under **Global instructions** shows in the same box.

Saving the box makes the app keep that text there and empty the `CLAUDE.md` file that held it. To read or change her directions from now on, she opens **Instructions for Claude** instead of the emptied file.